**Q: Can Claude Code debug a production error? I assume it only works with a full stack trace, and sometimes all I have is logs.**

Either kind of input works. When you have a trace, paste it into Claude Code:

```
> getting this in production:
TypeError: Cannot read properties of undefined (reading 'sessionId')
    at validateSession (src/auth/session.ts:47)
    at middleware (src/auth/middleware.ts:12)
what's going on?
```

Claude Code reads the files the trace references, here `src/auth/session.ts` and `src/auth/middleware.ts`. It explains what is undefined and why, then proposes a fix. A clean stack trace isn't required, though. For errors that lack one, paste whatever log output is available, and Claude Code reconstructs the failure from context to map it back to the responsible code.